**The trade-off when moving history to a thread with different tools**

Restarting a message thread (beta) under another system prompt or tool set means uploading the full conversation in a create request, whether a new SDK thread helper or a new beta tool runner sends it. On Claude Opus 5.6, Claude Opus 5.5, Claude Sonnet 5.6, Claude Sonnet 5.5, Claude Haiku 5.5, Claude Fable 5.2, Claude Fable 5.1, Claude Mythos 5.2 and Claude Mythos 5.1, the reasoning recorded so far is no longer valid there and may trigger a 400. The fix costs the model its earlier reasoning: drop all `thinking` and `redacted_thinking` blocks from the history before sending.